The `## Business context` block is where Anthropic's Small Business plugin keeps a business's resolved brand values. When the onboarding skill, `smb-onboard`, settles on a brand, it stores the values in the block's Brand colors and Logo fields. A Brand font line is added only when a usable font-family was found on the business's website. The plugin's artifact style guide gives the reason: every skill's artifact, meaning the HTML page a skill produces, can read the same tokens from this block and does not have to re-derive them.